**Can I submit cache warm-ups as a batch?**

*I have a few shared system prompts to warm after each deploy. I figured a Message Batches job holding several `max_tokens: 0` requests would be the tidy way to do it.*

Message Batches won't take them. On the Claude API, `max_tokens: 0` inside a Message Batches request is an `invalid_request_error`. A pre-warm, the zero-output call that writes a prompt prefix to the cache ahead of real traffic, has to go out as an ordinary request, such as `client.messages.create(...)` in the Python SDK, one for each prefix.

Consider the count as well. Each warmed prefix incurs a cache-write charge, so speculatively warming many distinct prefixes can cost more than the latency savings are worth.